**Worked example: one turn in a Claude Managed Agents session with async tools**

A developer builds a Python chat client on the "Reference: Custom Tool Loop" from the Python README and creates a session with `async_tools={"type": "enabled"}`, so the agent can work while calls run. The custom tools are `build_report`, which is slow, and `create_ticket`, which would make a duplicate if run twice. The reference loop supports async tools but keeps no record of started calls or results. Because `create_ticket` is not safe to repeat, the developer adds one in durable storage.

1. The user asks for a report and a ticket. The agent writes a script that calls its tools, and Anthropic's servers run it. The client receives no event for the script, only the usual events for each call.
2. An `agent.custom_tool_use` event for `build_report` arrives with `evaluated_permission` set to `allow`. The client records the event ID and starts the tool in the background.
3. A second event, for `create_ticket`, arrives with `ask`. The client sends an allow confirmation and starts the tool when the server echoes it.
4. The user types a follow-up question. Input is read outside the stream loop, so the message goes out immediately with `events.send`, although both calls are open.
5. `create_ticket` finishes first. The client stores the result and sends it while the session is still `running`. Answers can come in any order, and waiting for further calls is unwise because the server can hold one back until others are answered.
6. `build_report` finishes, and its result is recorded and sent the same way.